**Q: What do I call in anthropic-sdk-go to list skills and delete one? And does the delete hand back the skill?**

Listing is `client.Skills.List` and deletion is `client.Skills.Delete`. In the Anthropic Go SDK, `List` sends GET /v1/skills, takes an `anthropic.SkillListParams`, and returns `(*pagination.PageCursor[anthropic.Skill], error)`.

`Delete` sends DELETE /v1/skills/{skill_id}. It takes the skill ID as a string and an `anthropic.SkillDeleteParams`. Its return type is `(*anthropic.DeletedSkill, error)`, so you receive a `DeletedSkill` and not the `anthropic.Skill` type that appears in the list.

A `context.Context` is the first argument of both.

```go
// params is an anthropic.SkillListParams
page, err := client.Skills.List(ctx, params)

// body is an anthropic.SkillDeleteParams
deleted, err := client.Skills.Delete(ctx, skillID, body)
```